A change to `guest_policy`, which controls Claude Tag's behavior while a Slack guest is in a channel, affects sessions differently by level. On a channel, it can end the sessions running there, including when Set Up Slack Channel is the request making the change. Those sessions end in the background, without the response waiting. On a workspace, nothing ends immediately, though a session in a channel that inherits the policy can end on its next incoming message. The Claude Tag API is in beta for Claude Enterprise organizations only.